To learn whether an API key is configured for Anthropic's computer-use-best-practices demo without revealing the key, a single line tests that `.env` exists and quietly matches a non-empty `ANTHROPIC_API_KEY` entry using `grep -q`:

```bash
[ -f .env ] && grep -q '^ANTHROPIC_API_KEY=.' .env && echo 'API key: set' || echo 'API key: missing'
```

Only a status message is echoed. Claude runs this check during the environment phase of the `first-run` skill, the demo's guide for new users in the claude-quickstarts repository.